"How many papers is enough?" a rotation student asks, looking at a reference manager stuffed with unread articles. Skill 9, the Meta-Framework of the scientific-problem-selection skill in Anthropic's bio-research plugin, suggests tracking about 30-50 papers in total and calls them the project's foundation. The workflow runs through numbered skills, and five of them contribute to the count:

- ~10-15 key papers from Skill 1 (Ideation)
- ~5-10 technical papers from Skill 2 (Risk)
- ~5-10 impact exemplars from Skill 3 (Impact)
- ~5 parameter lessons from Skill 4 (Parameters)
- ~3-5 pivot examples from Skill 6 (Adversity)

All of these figures are approximate. The student can sort her collection into the five groups, keep roughly the suggested number in each, and see which group is short. Ideation supplies the largest share and adversity planning the smallest.